**How do I start a streaming Messages API request in Go?**

I'm new to the Anthropic Go SDK and want Claude's reply to arrive piece by piece instead of all at once. Which call do I use?

**Answer:** Call `client.Messages.NewStreaming`. It takes a context and an `anthropic.MessageNewParams` value holding the model, the token limit and the conversation, and it returns a stream of events:

```go
stream := client.Messages.NewStreaming(context.Background(), anthropic.MessageNewParams{
    Model:     "claude-opus-5-6",
    MaxTokens: 64000,
    Messages: []anthropic.MessageParam{
        anthropic.NewUserMessage(anthropic.NewTextBlock("Write a haiku")),
    },
})
defer stream.Close()
```

Here the prompt is a text block built by `anthropic.NewTextBlock` and wrapped in a user turn by `anthropic.NewUserMessage`. From this point, you read events in a `for stream.Next()` loop, fetch each one with `stream.Current()`, and check `stream.Err()` once the loop is over.